Reviewing the history of a Claude Managed Agent means seeing each version alongside the time it was updated. In PHP those two values are the `version` and `updatedAt` properties of the items in the agent's version list, and the date can be rendered in ATOM format. The list comes from `agents->versions->list()` in the PHP SDK's beta namespace, iterated via `pagingEachItem()`.

```php
$versions = $client->beta->agents->versions->list($agent->id);
foreach ($versions->pagingEachItem() as $version) {
    $when = $version->updatedAt->format(DateTimeInterface::ATOM);
    echo "{$version->version} {$when}\n";
}
```